While building a sales-email assistant, a developer copies a recovery setting for rejected reasoning blocks into a Claude API request body. The call now returns a 400 `invalid_request_error` whose message ends in:

```text
block_binding: Extra inputs are not permitted
```

The field name is spelled correctly. `thinking.block_binding` holds the setting for thinking blocks (Claude's reasoning, returned in the history) that fail the prefix check, and it is a beta control. Sending it without the `thinking-binding-controls-2026-08-01` beta header produces exactly this rejection.

Three fixes apply: add that beta header, turn thinking on, or delete the field from the request. For the email assistant, which copied only the body, the missing header is the thing to add. On Claude Sonnet 5.5 and Claude Haiku 5.5, the field also needs `thinking: {"type": "adaptive"}`.